**`max_items` in `anthropic_beta_bedrock_memories`**

`max_items` is an optional number accepted by the `anthropic_beta_bedrock_memories` data source, which lists memories from a memory store in the Anthropic Terraform provider. It sets the maximum number of items to fetch. When it is left unset, or set to 0, there is no cap and all items are fetched.

```hcl
data "anthropic_beta_bedrock_memories" "example" {
  memory_store_id = "memstore_..."
  max_items       = 10
}
```